Which labels should go in the failure column? A developer building a translation queue for a subtitling studio stores one row per failed Claude API call and has been inventing names like "too_fast" and "bad_key" by hand.

The API names its errors itself, and the SDKs expose that name through the `.type` property on status errors (`.errorType()` in Java, `.Type()` in Go). Values include:

- `"invalid_request_error"`: HTTP 400, invalid request format or parameters, not retryable.
- `"authentication_error"`: HTTP 401, invalid or missing API key, not retryable.
- `"rate_limit_error"`: HTTP 429, too many requests or a monthly spend cap. It is retryable unless the spend cap caused it.
- `"overloaded_error"`: HTTP 529, the API is temporarily overloaded, retryable.

In Python the studio's worker can store the value directly:

```python
except anthropic.APIStatusError as e:
    print(e.type)
```

These four are not the full list, so the column should accept other type strings too.